**Putting all dispatched sessions in restricted mode**

To have each background session from one Claude Code agent view run in restricted mode, you set it once when opening the view and it covers all sessions dispatched from there. The effect per session equals launching that session with the top-level `--restricted` flag. This option needs Claude Code v2.1.248 or later, and agent view itself is in research preview. The command to run from your shell is `claude agents --restricted`.